Two problems with removing background sessions were fixed in Claude Code v2.1.216. A stop attempt that failed used to cancel the delete waiting behind it, and a deleted session with a dead worker process used to come back at the next refresh of agent view, the research-preview list of sessions. After the release, such a session stayed gone, and a failed stop no longer blocked the deletion triggered by pressing `Ctrl+X` twice.